**claude-science.work_folder**

`claude-science.work_folder` sets where a machine connected to Claude Science with remote control saves results. To change it after setup, run this on the machine:

```bash
~/.local/bin/claude update && ~/.local/bin/claude remote-control --only-plugins claude-science --config claude-science.work_folder=/path/to/folder
```

Press Ctrl+C first if the machine is connected in an open terminal. The folder has to be new or empty and sit outside your data folders. The change works only with the sandbox on.